Last month a transit planner had Claude make a presentation on bus route changes. The board now wants to see it again, and she is scrolling through old conversations trying to remember which one held it.

Searching conversations isn't necessary. In Claude Desktop for Claude for Government, work made with Design and Slides (beta, Claude Desktop 6.6395.0 or later, turned on by administrators) is listed on one page. She clicks **Artifacts** in the sidebar, then clicks the deck to open it. Designs such as posters and mockups are found the same way.

With Cowork, the **Artifacts** page also lists her other artifacts, which are the interactive pages that Claude builds for her, so the list may hold more than designs and decks. She should look on the computer where she made the deck, because designs and decks are kept on that computer and are available only there.